Confirming a plan for CAD variants, generating them and writing the manifest that describes them all fall within Steps 3 to 7 of `design-space-explore`. This Claude for Manufacturing skill builds its variants from an engineer's existing Autodesk Fusion model. Across those five steps, the reference file it points Claude to for the plan, the generation and the manifest is `reference/variant-generation.md`.